**Q: A user imported an old Code session into Claude Desktop and it was deleted shortly afterward. I thought the import reset the idle clock?**

Check the app version. With `codeSessionRetentionDays` set, Claude Desktop on third-party (3P) deletes Code sessions after that many days without activity, and idle time normally counts from the last activity or from the import, whichever is later. Versions before Claude Desktop 6.28899.6 are an exception: they can delete an imported Code session soon after the import if the session's last activity is older than the retention period. An old session imported on one of those versions can therefore disappear well before a full period has passed since the import.